Rule R2, "Standard and strand scope preservation", belongs to the English language arts (ELA) reference of Anthropic's `k12-lesson-differentiation` skill. It states: "Every tier addresses the original standard. Every learning component stays in play across all tiers." The tiers are the below-, at- and above-level versions of a lesson. ELA lessons commonly interweave literacy strands (reading comprehension, vocabulary and writing), and differentiation must address each strand present. For below-level students, a strand is scaffolded instead of dropped.